Disabling `check_jti` on a federation issuer is the last-resort fix for `jti_reused` failures in Workload Identity Federation for the Claude API. A federation issuer (`fdis_...`) registers an OIDC identity provider with your organization, and by default its JWTs with a `jti` claim can be exchanged once. Turn the check off only when the token source cannot rotate often enough. The change is issuer-wide: every federation rule on that issuer loses replay protection.